Claude.ai in the browser was where Brendan MacLean, principal developer of the Skyline protein analysis software, ran his early experiments with Claude. He would describe a problem, get a response and copy a whole C# file back into his project. He limited the scope to contained problems that he could describe without any reference to project code. "It became very laborious once changes became more incremental," he says. Each session felt to him like starting from scratch.